**Q: Terminal shows `Session idle: end_turn` and my script quits. Success? And which events ought to end the loop?**

Yes, that last line means the turn is over. A basic Python client for async tools (custom tools run in the background) in Claude Managed Agents, a beta under the header `managed-agents-2026-04-01`, has two exits:

```python
case "session.status_idle":
    if event.stop_reason.type != "requires_action":
        print(f"Session idle: {event.stop_reason.type}")
        break
case "session.status_terminated":
    break
```

An idle event at `requires_action` is excluded because a call still waits on you. Notice that the idle branch prints whichever stop reason arrived, so read the line: `end_turn` is the finished case, and another reason deserves a look. The rule fits a narrow setup of one tool call, no budget and no other call waiting on the client. A real application also has to handle failures, such as a stream that ends early.